**Showing a status line for each subagent**

An interface built on the TypeScript Agent SDK might display one short line about what each subagent is doing. Such text can arrive in the `summary` field of `task_progress` events, and it covers background subagents as well as foreground ones. The summaries are not generated unless requested, since the controlling option defaults to `false`. To get them, pass `agentProgressSummaries: true` in the `query()` options.